"I've never really used one of these tools, and I only get ten minutes between incubations." That is how Kofi, a bench technician in a microbiology group, explained why he kept putting off learning about AI.

Neither objection rules out AI Fluency for Scientists, a beta course on Claude Academy. It is written for working scientists in the life sciences, whether their work is at the bench, computational or clinical, and it requires no AI experience. Each lesson takes 2 to 7 minutes, so one of them fits into Kofi's ten-minute gap. Most of the lessons are hands-on exercises in Claude, which means he learns by trying tasks with Claude instead of only reading about them.